**`conv_42` on every traced turn: where does it go?**

*Anthropic C# SDK, OpenTelemetry on. Multi-turn support bot. Want one ID on all calls of a thread. New client per thread?*

Derive a client from the one you already have. `WithOptions` takes a function that returns modified options, and the `OpenTelemetryRequest` option holds a `ConversationId`:

```csharp
var conversation = client.WithOptions(options => options with
{
    OpenTelemetryRequest = new() { ConversationId = "conv_42" },
});
var message = await conversation.Messages.Create(parameters);
```

Send each turn of that support thread through `conversation`, since that derived client is the one carrying the ID. For a different thread, call `client.WithOptions` again with that thread's own `ConversationId`. Note that the property is `OpenTelemetryRequest`, which is separate from the client's `OpenTelemetry` property that holds settings such as the content mode.